# Troubleshooting: the Agent tool reports an unexpected model or lacks a key

These entries apply to the output of the built-in `Agent` tool, which launches subagents, as read from `UserMessage.tool_use_result` in the Python Agent SDK.

**The call asked for one `model`, but `resolvedModel` shows another.**
On a result with `status: "completed"`, `resolvedModel` is the model on which the subagent began. An override such as `availableModels` can make it differ from the request, so a mismatch isn't an error in itself. If the key is absent altogether, check the version: it needs Claude Code v2.1.174 or later.

**A background launch shows a model that the agent didn't start on.**
The same key has a different meaning when `status` is `"async_launched"`. There it names whichever model was active at the moment the agent moved to the background, so any swap before that point shows up in it. Claude Code v2.1.212 or later behaves this way.

**`modelsUsed` has no value.**
This is normal for a run that stayed on one model, since the field is set only after a mid-run swap. When set, on either the `completed` or the `async_launched` variant, it lists the models in order of use and collapses consecutive repeats. It also requires Claude Code v2.1.212 or later.

**`usage` has no `output_tokens_details` or `fallback_credit`.**
Each key has a minimum SDK release:

- `output_tokens_details`: Python Agent SDK v0.2.136 or later, which bundles Claude Code v2.1.228.
- `fallback_credit`: Python Agent SDK v0.2.162 or later, which bundles Claude Code v2.1.285.

Inside `output_tokens_details`, `thinking_tokens`, when present, counts how many output tokens of the subagent's final API request were thinking tokens.